**Need to force every user of our Claude apps gateway to sign in again, all at once. Steps?**

Start in your identity provider (IdP) by revoking the refresh tokens. Then replace the whole `session.jwt_secret` value in the gateway's configuration with a new secret and roll the deployment. Replacing the whole value matters, because the gateway validates bearer tokens locally with its JWT secret, and old tokens still verify while the old secret remains in the array. This is the opposite of a staged rotation, where you list the old and new secrets together so that existing sessions stay valid until the `ttl_hours` lifetime has passed.